The `condition` matcher in a Workload Identity Federation rule on Claude Platform holds a Common Expression Language (CEL) expression, and that expression is a security boundary. If it evaluates to `true` for more inputs than its author intended, the rule grants broader access than intended. The static matchers, `subject_prefix`, `audience` and `claims`, are preferred whenever they can express the constraint.